A parcel locker company rotates the keys for four different services each quarter and wants one script to refresh everything Claude uses. The developer needs to know what to send for each.

In the Claude Tag API (beta, Claude Enterprise only), an update to a Bundle credential takes the new secret in `auth`, beside the credential's `type`, and that secret overwrites the stored one. The fields depend on the type:

| Type | Secret in `auth` |
| --- | --- |
| `bearer` | `headers`, listing every header with its value |
| `basic` | both `username` and `password` |
| `gcp_service_account_key` | `key` |
| `oauth2_jwt_bearer` | `private_key` |

A `bearer` credential with two headers needs both in the update, even if only one value changed, since its `auth` object is replaced whole. The script should skip credentials whose `read_only` is `true`, as the API can't rotate their secrets.